**Q: Doesn't the Zoom skill's Component View example call `client.init()` with nothing but the container element?**

It passes more than that. In the `zoom-meeting-sdk-web` skill from the partner-built Zoom plugin, the architecture outline shows `client.init({ zoomAppRoot })`, but the sample implementation for Component View, the embeddable option of the Zoom Meeting SDK for Web, sets five properties:

```ts
await client.init({
  zoomAppRoot: document.getElementById('meetingSDKElement')!,
  language: 'en-US',
  patchJsMedia: true,
  leaveOnPageUnload: true,
  customize: {
    video: { isResizable: true, popper: { disableDraggable: false } },
  },
});
```

Here `zoomAppRoot` is the DOM element that hosts the meeting. The example also sets `language` to `'en-US'`, sets both `patchJsMedia` and `leaveOnPageUnload` to `true`, and supplies a `customize` object whose `video` entry has `isResizable: true` and `popper: { disableDraggable: false }`.